**How does the Claude for Legal privacy plugin handle a request from someone asking for their data? I believe it's called a DSAR.**

A DSAR is a data subject access request, and the `privacy-legal` plugin has a command that walks you through one:

```
/privacy-legal:dsar-response
```

The steps come in a set order: classify, verify, locate, exemptions, draft. In practice that means identity verification, a walk through your systems, a look at exemptions and then a response draft. The command uses the systems list held in the plugin's config CLAUDE.md, the file that stores your team's practice profile. The response it produces is a draft for attorney review.